Aiko, a data analyst, has a cleanup script that crashes on Mondays. The assistant she has been asking gives her plausible guesses in text, but it never opens the script or runs it, so each guess leaves her to do the checking.

Claude Code closes that gap with tools, which are what make it agentic, that is, able to act. Without tools, Claude can only respond with text. With them, it can read code, edit files, run commands, search the web and interact with external services. Each tool use returns information that feeds back into the loop and informs Claude's next decision.

Aiko starts `claude` in the script's folder and describes the crash. Claude can read the script, run it and use the resulting error message to decide what to look at or edit next.